# Comparing the Per-Rule Endpoints for Claude API Federation Rules

Six Claude API endpoints act on one specific federation rule, a workload identity federation resource identified in the path by `{federation_rule_id}`. Three concern the rule itself, and three concern its workspaces.

| Operation | Method | Path |
|---|---|---|
| Get the rule | GET | `/v1/organizations/federation_rules/{federation_rule_id}` |
| Update the rule | POST | `/v1/organizations/federation_rules/{federation_rule_id}` |
| Archive the rule | POST | `/v1/organizations/federation_rules/{federation_rule_id}/archive` |
| Add a workspace | POST | `/v1/organizations/federation_rules/{federation_rule_id}/workspaces` |
| List workspaces | GET | `/v1/organizations/federation_rules/{federation_rule_id}/workspaces` |
| Remove a workspace | DELETE | `/v1/organizations/federation_rules/{federation_rule_id}/workspaces/{workspace_id}` |

**Pairs that share a path.** Getting and updating a rule use an identical path, and only the method separates them: GET retrieves and POST updates. Workspaces follow the same pattern, since GET on the `/workspaces` path lists them and POST adds one.

**Three uses of POST.** The end of the path shows which operation a POST performs. A path ending at the rule ID updates the rule, one ending in `/archive` archives it, and one ending in `/workspaces` adds a workspace.

**Archiving versus removing.** A rule is archived with POST, whereas a workspace is removed from a rule with DELETE. Workspace removal is also the only one of the six whose path holds two IDs, `{federation_rule_id}` and `{workspace_id}`.

**What all six share.** Each requires an OAuth access token with the `org:admin` scope and does not accept Admin API keys.